Paging comes last when a team sets up Claude's standing work with Anthropic's oncall-kit, and it waits until the shadow period has ended. During that period, Claude's diagnoses are posted to a review channel for daily grading instead of appearing in alert threads. The first things a human pastes into the channel are the read-only routines, such as the weekly handoff. This installation sequence is stated at the top of the kit's `templates/routines.md` file, which says that the order matters.